**Decision guide: how far can thinking be reduced on each Claude 5.5 model?**

Thinking is the reasoning a model produces before and between answers and tool calls, and reducing it is one way to lower latency on the Claude API. Work through these questions in order.

**1. Which model handles the request?**
- Haiku 5.5 can turn thinking off with `thinking: {"type": "disabled"}`. Neither Opus 5.5 nor Sonnet 5.5 accepts that value.
- Sonnet 5.5 goes no lower than `thinking: {"type": "between_tools"}`. This is different from turning thinking off: the up-front thinking before a reply's first output is dropped, while a lighter amount remains between tool calls.

**2. What effort level is set?**
Both settings work only at `high` effort or below.

**3. On Sonnet 5.5, how do replies begin?**
If a reply would normally open with a long think, as a long written answer does, `between_tools` can shorten the wait. If every reply starts with a lookup, nothing sits up front to be skipped, so expect no saving. The claims desk agent in the Claude Cookbook's latency optimization guide was of this second kind.

**4. On Haiku 5.5, does your eval still pass?**
Run your eval with thinking on and with it disabled, then compare accuracy as well as seconds. In the same guide, published November 2, 2026, the faster times Haiku 5.5 reached without thinking cost about one answer in four. Its recommendation was to leave thinking disabled only where your own eval shows that accuracy holds.